A regulatory affairs associate at a small drug developer spends much of her week with Claude open in one window and regulatory references in another. She wonders whether anyone offers a way to bring trusted regulatory answers into Claude itself, and where she would look for it.

One listing in the Claude marketplace on claude.com matches that need: Cortellis Regulatory Intelligence, a connector made by Insira. Its tagline on the listing reads "Trusted Regulatory Answers, by Insira". The page sits at https://claude.com/marketplace/plugins/cortellis-regulatory and carries an "Add to Claude" link, which opens in a new tab.

The listing calls the connector the Cortellis Regulatory MCP and says it links Claude to Insira's global regulatory content, so that she can ask regulatory questions in natural language inside Claude.